**Will an older model just ignore the wait tool?**

*We share one tools array across several Claude models, some older than Opus 4.8. I assumed the older ones would skip the async parts. Is that safe?*

It isn't. Models older than Claude Opus 4.8 don't support async tools, and the Messages API rejects the request with a 400 error. Any one of three things triggers it: the wait tool (`wait_20261101`) in `tools`, a running result (a `tool_result` block with `status: "running"`), or a late result (any result for a call after its first one). Declaring the wait tool is therefore enough to fail, even if no call ever runs in the background. Leave all three out of requests to older models.